**I'm new to MCP tunnels. What does one tunnel look like when the Admin API lists them?**

`GET /v1/organizations/tunnels` on the Anthropic Admin API returns tunnels in its `data` array. An example entry from a 200 response looks like this:

```json
{
  "id": "tnl_01Hx9Kp2RtQvMn3sWbYdLcF8",
  "archived_at": "2024-11-01T23:59:27.427722Z",
  "created_at": "2024-10-30T23:58:27.427722Z",
  "display_name": "Production",
  "domain": "a1b2c3d4.tunnel.anthropic.com",
  "type": "tunnel",
  "workspace_id": "wrkspc_01AbCdEfGhJkLmNpQrStUvWx"
}
```

The example has seven fields: `id`, `archived_at`, `created_at`, `display_name`, `domain`, `type` with the value `"tunnel"`, and `workspace_id`. Since you are just starting, note that this endpoint is deprecated and will be removed after a migration window. New integrations should use `/v1/tunnels` on the Claude API.